**Troubleshooting: You Are Unsure Whether Claude Understands Your Knowledge Base Prompt**

**Situation.** You have pasted help articles into a prompt for an IT support assistant built on Claude. You want evidence that Claude knows how to use the articles and the reply format.

**Check the layout of the entries.** Anthropic's IT support prompt encloses all articles in a `<kb>` tag and describes each one with three child elements, which are `<id>`, `<title>` and `<content>`:

```text
<kb>
  <entry>
    <id>2</id>
    <title>Connect to VPN</title>
    <content>1. Install GlobalProtect from software center
2. Open GlobalProtect, enter "vpn.ourcompany.com"
3. Use AD credentials to log in</content>
  </entry>
</kb>
```

**Ask Claude to test itself.** After the entries, the instruction to consult them first and the reply format, add a request for self-made questions:

```text
When helping users, always check the knowledge base first. Respond in this format:

<response>
  <kb_entry>Knowledge base entry used</kb_entry>
  <answer>Your response</answer>
</response> Write some test questions for yourself and answer them using the knowledge base, just to make sure you understand how to use the knowledge base properly.
```

**Read the results.** The sample reply to that prompt, which had a password entry as well as the VPN entry, poses two questions. One is about a forgotten email password. The other is "I'm working from home today. How do I access internal resources?" Each answer arrives in a `<response>` block. For your own prompt, confirm that every test question is matched with the right entry, that the steps agree with the `<content>` text, and that the format is intact.